**Q: Do my route handlers in a commerce-agents service need to call `save` after changing a session?**

They don't. In a service shell scaffolded by `/scaffold-commerce-agent` on the `anthropics/commerce-agents` packages, the session record is written back at two points: the request dependency writes it when the request ends, and `stream_turn` (copied from `examples/demo_common/host.py`) writes it when the stream ends. Routes therefore do not call `save`. The exception is code that holds a session record outside a request, such as a fan-out or seeding. Neither write-back point covers that code, so it must call `save` itself.